**Submission status and reviewer feedback in the developer portal**

The developer portal at claude.ai/directory/manage shows the status of a submission to Claude's Connectors Directory, together with any feedback that reviewers have left. It is the same portal where the author submitted the connector, meaning a remote MCP server or an MCP App. Anthropic scans submissions automatically for policy compliance, and some also get a review from a person, with review times that vary by queue volume.